**Q: Am I right that the price target in an initiating-coverage report from Anthropic's equity-research plugin is a 12-month one?**

Yes. The skill's Task 5 (Report Assembly) reference in anthropics/financial-services sets a time horizon of 12 months for Price Target & Recommendation, with the target shown alongside its percentage upside from the current price. The final rating is one of BUY, OUTPERFORM, HOLD, UNDERPERFORM or SELL. The write-up also lists 3-5 key catalysts with specific timeframes and 3-5 key risks to the price target with their impact quantified. The repository's README warns that outputs are draft analyst work for review by a qualified professional and are not investment advice.